`/productivity:start` is the bootstrapping command for workplace memory in Anthropic's productivity plugin, published in the GitHub repository anthropics/knowledge-work-plugins. According to the plugin's memory-management skill, the command initializes memory by scanning the user's chat, calendar, email and documents. From those it extracts people and projects, and it starts building the glossary of workplace terms and names.

```
/productivity:start
```